Ticket sales for a music festival open at noon, and the C# FAQ bot's log fills with failed Claude calls. To tell "too many requests" apart from "server trouble", the developer has been searching the error text for keywords, which is fragile.

The official Anthropic C# SDK provides exception types for this, in the `Anthropic.Exceptions` namespace. They include `AnthropicApiException`, `AnthropicRateLimitException` and `Anthropic5xxException`, among others. After importing the namespace, the bot can branch on the exception's type and drop the string matching:

```csharp
using Anthropic.Exceptions;

try
{
    // call the Claude API
}
catch (AnthropicRateLimitException) { /* rate limited */ }
catch (Anthropic5xxException) { /* 5xx error */ }
catch (AnthropicApiException) { /* API error */ }
```

The root `Anthropic` namespace holds `AnthropicClient` and top-level options, so the exceptions need their own `using` line.